Claude Code, Anthropic's example of an agentic system that executes development tasks autonomously, is described in the company's agentic coding article debugging a production issue. It analyzes the error report, searches relevant log files, traces the issue across multiple services and identifies the root cause, which in this example lies in a shared library. It then generates a fix that doesn't break dependent systems, creates test coverage for the edge case and prepares a pull request with detailed documentation. If the first hypothesis proves wrong, it pivots to alternative explanations rather than stopping.